An office administrator in Belfast keeps a list of the add-ons her colleagues use with Claude and notes which tools each one provides. A colleague wants to add one for finding local tradespeople, so she needs the exact tool names for the Checkatrade plugin.

The Checkatrade plugin for Claude provides two tools: `findTradespeopleV1` and `bookExpressJobV1`. Their names echo the two things the plugin lets Claude do. One is finding tradespeople: given a valid UK postcode and a plain-English job description, Claude returns ranked local results. The other is booking a job through Checkatrade Express, the fixed-price options for common, straightforward work such as boiler servicing. She records both identifiers as written, including the `V1` ending on each.